**I was told Claude Desktop can only read from Gmail and Drive and can't send files to them. Still true?**

That's not the case in Claude Desktop 20.10192.0 or later on third-party inference. With Google's Gmail and Drive MCP servers set up as managed servers, Claude can attach files to Gmail emails and drafts and upload files to Google Drive. An admin turns this on by setting `mcpFileUploadsEnabled` to `true`. Be aware that the setting isn't limited to Google: it also lets Claude send files to your organization's other managed MCP servers. Size limits and approvals apply to exchanging files with managed servers, so review those before enabling it. Opening incoming Gmail attachments is a separate feature that needs version 19.56994.0 or later.